**`self-hosted-runner decode-token`**

`self-hosted-runner decode-token` is a subcommand of the runner binary in Claude Code self-hosted environments, which are in public beta on Team and Enterprise plans. It strips the session token's prefix, verifies the signature against the JWKS endpoint, checks expiry and prints the claims as JSON. Wrapper scripts, which run inside the session before Claude starts, can call it in place of a JWT library. The `iss`, `aud` and `ccr:role` claims go unchecked, so a wrapper that bases an auth decision on them has to read them from the output and compare them itself.

```bash
"$CLAUDE_RUNNER_CLAUDE_BIN" self-hosted-runner decode-token
```